**On Windows, my Android build for a Zoom Video SDK React Native app keeps dying with `build.ninja` regeneration errors. My project is buried about ten folders deep, if that matters at all.**

It likely does. The React Native Video SDK troubleshooting guide in the Zoom plugin for Claude has an entry for Android native builds that fail on deep Windows paths. The symptom it describes is CMake or Gradle failures in native modules, for example repeated `build.ninja` dirty/regeneration failures.

The guide's fix has two parts. Move the project to a short path, such as its example:

```
C:\temp\rn-video-sdk-example
```

Then clean the Android artifacts and rebuild from that shorter path. The guide lists both steps, so do the clean as well as the move.